A nurse who has just moved to a new town needs a car, but she knows little about makes and trim levels. She can say what she wants from a vehicle, though she could not name a model that fits.

CarGurus, a plugin listed in the Claude marketplace, is meant for this kind of shopper. Its tagline is "Find, buy, and research cars", and it lets users find the right new or used car by describing what they are looking for in plain language. Because the input is an ordinary description, the nurse can write out her needs in her own words. The plugin covers both new and used cars, so either kind is open to her. To get started, she opens the CarGurus listing in the Claude marketplace and selects "Add to Claude".